Workforce adoption of Claude went beyond what World Wide Technology had foreseen, according to one of its senior leaders, and he singled out Claude Cowork. The uptake was not "fully anticipated," he said, "especially around Cowork," one of the tools every WWT employee received at a workforce AI summit. The speaker, quoted in Anthropic's case study of the company, was Chad Bockert, SVP of WWT's AI Transformation Office.